**Q: My Managed Agents client sends "Hello" and then subscribes to events, but sometimes the first part of the agent's activity never shows up. Is the stream flaky?**

The order of your calls is the cause. A client driving a Claude Managed Agents session should always open the event stream before it sends the kickoff event, meaning the first event that gets the agent working, such as a `user.message`. If you send first, the agent may process that message and emit its first events before your consumer is attached, and your client misses them.

Swap the two steps. In the TypeScript SDK, call `client.beta.sessions.events.stream(session.id)` first, then `client.beta.sessions.events.send()` with your message, and only then start iterating over the stream.